**Q: Is the developer role enough for an on-call engineer who may need to rotate an MCP tunnel token at 3 a.m.?**

It isn't. In the Claude Console, rotating the tunnel token takes the admin role in your organization, as do creating tunnels, archiving tunnels, and managing certificates. Someone with the developer role can open the **MCP tunnels** page and read a tunnel's details, which helps with diagnosis, but that access is view-only. If Console token rotation or certificate changes are part of your on-call runbook, make sure a person with the admin role is reachable. This applies to MCP tunnels on Claude Platform, which are in research preview.